Filling in a Claude Platform user profile, the record for one end customer, comes with two content rules. First, protected health information (PHI) must stay out, the reason being that the user profiles API is not HIPAA-eligible. Second, if you label the customer, give the name they go by in the real world; a company should appear under its legal name where that is known to you. The field for that label is `name`.